Consider a Claude API application that has to be both affordable and responsive. A report listing only dollars saved would hide part of the effect, because some cost levers make results arrive later. The report should carry seconds alongside dollars. Two levers with this side effect of added latency are re-running failures at higher effort and, more than any other, batch processing.